The `spinnerVerbs` setting in Claude Code takes an object with two fields that control the rotating verb the spinner shows during a turn. `verbs` is an array of strings, and `mode` says how Claude Code uses them. With `"append"`, your verbs join the built-in set. With `"replace"`, only your verbs appear. One exception applies: if `mode` is `"replace"` and `verbs` is empty, the built-in verbs stay in place. The following settings file adds two verbs to the built-in set:

```json
{
  "spinnerVerbs": {
    "mode": "append",
    "verbs": ["Pondering", "Crafting"]
  }
}
```